**I was going to attach `AdministratorAccess` to my self-hosted Agent Proxy's AWS role to get Claude Code sessions working fast. Any reason not to?**

Yes, skip that. Sessions' AWS requests get signed as the self-hosted Agent Proxy's identity, so keep administrator-level policies such as `AdministratorAccess` off it, and don't grant it CloudFormation actions either.

Watch `iam:PassRole` as well. The identity shouldn't have it on the proxy's role, on the orchestrator's role, or on any role able to read the proxy's secrets or the disk of a proxy, runner, or orchestrator. For those same roles, don't let the identity assume them, and don't let it change code that runs under them. Write a policy that covers only the calls your sessions make.